A task that relies on a lot of earlier history loses raw detail whenever that history is summarized and cleared. Compacting rarely preserves more of it, and the trade-off is a higher cost per call alongside fewer compactions. For this situation the Claude Cookbook of November 24, 2025 suggests letting usage reach 100k-150k tokens, its high range. That number is assigned to `context_token_threshold`, part of the `compaction_control` parameter used with `tool_runner` in the Anthropic Python SDK (0.74.1+). SDK-based compaction is aimed at older models or cheaper summarization, and Opus 4.6 users are steered toward server-side compaction.